**Is there something for Claude that will just plot an equation and show me where it hits zero?**

The Graphing Calculator plugin does that. It is listed in the Claude marketplace at claude.com/marketplace/plugins/graphing-calculator. You type a formula and get its graph back, and the listing says certain features of the curve are calculated and marked on it: the zeros, the high and low points, and the crossings. In the listing's own words: "Type a formula and get its graph, with zeros, high and low points and crossings calculated and marked." The points where your equation hits zero are therefore among the things it works out for you. The marketplace page has an "Add to Claude" link for adding the plugin.